`[runner:git] lifecycle hooks:` begins a line that the Claude Code self-hosted runner prints at startup on v2.1.280 or later. It reports four things about the git that runs inside the `checkout` and `post-session` hooks: the hooks path, the allowed protocols, the gpg programs and the signing mode in effect. The runner is the process you deploy for self-hosted environments, which are in public beta on Team and Enterprise plans.